# Questions and answers: where `/code-review` findings appear in Claude Code

**What do I get in a terminal session?**
Text in Claude's reply. There, `/code-review` runs the review as a forked subagent and Claude reports the findings in writing.

**What about a non-interactive run?**
A `-p` run with text or JSON output also receives the findings as text in the reply. The review still follows your `CLAUDE.md` in that mode.

**When does Claude use the `ReportFindings` tool?**
It does so when a host application asks for the findings list, as the desktop app does. Claude then reports through `ReportFindings` in place of reply text.

**Does the effort level change that?**
No. A host's request for the findings list applies at every effort level.

**How can I tell which reported findings were dealt with?**
If Claude fixes findings later in the same session after reporting them through `ReportFindings`, it reports them a second time. Claude Code updates the list and gives each finding one of three marks: fixed, skipped, or no change needed.

**Can the findings go to my pull request or merge request?**
Yes, add the `--comment` flag, and Claude posts them as part of the review:

```text
/code-review --comment
```

The format depends on the platform. A GitHub pull request receives inline comments, whereas a GitLab merge request receives one note containing the findings.